**`./setup.sh` and `docker build` for the Computer-Use Demo**

The Computer-Use Demo in the anthropics/claude-quickstarts repository is an environment and set of tools that Claude can use to control a desktop computer. Its CLAUDE.md development guide lists two preparation commands. The script `./setup.sh` sets up the environment, and `docker build` creates the Docker image with the tag `computer-use-demo:local`.

```bash
./setup.sh
docker build . -t computer-use-demo:local
```